# How to preload skills into a Claude Code subagent

A Claude Code subagent can begin its task with domain knowledge already in context. The `skills` frontmatter field does this, sparing the subagent from discovering and loading those skills while it works.

**1. List the skill names.** The field is a YAML list:

```yaml
---
name: api-developer
description: Implement API endpoints following team conventions
skills:
  - api-conventions
  - error-handling-patterns
---

Implement API endpoints. Follow the conventions and patterns from the preloaded skills.
```

At startup, Claude Code injects the full content of each listed skill. Only the first 32 distinct names in the list are loaded.

**2. Confirm that each skill is eligible.** Preloading draws from the set of skills that Claude can invoke, so a skill marked `disable-model-invocation: true` can't be preloaded. The bundled `/verify` skill, which Claude can't run on its own, falls in this group. A listed skill that is missing or disabled, by your organization's policy for example, is skipped, and Claude Code writes a warning to the debug log.

**3. Decide on access separately.** The list governs what is preloaded and doesn't limit what the subagent can reach. Even with no `skills` field, a subagent can find and invoke project, user and plugin skills through the Skill tool. To shut off skill invocation completely, leave `Skill` out of the `tools` list or put it in `disallowedTools`.

**4. Check that you have the right direction.** The inverse arrangement is `context: fork`, which is set in a skill. There, the skill's content is injected into the agent you specify. With `skills`, the subagent owns the system prompt and loads the skill content. Under either arrangement, the subagent starts without your conversation history.